Mei-Ling maintains an internal wrapper library at a publishing house. A colleague's code fetches one line of agent work from Amazon Bedrock and stores the result in a variable called `data`, and nobody reviewing the code can tell what it holds. She wants to label it with its real name.

The colleague's code calls Get Session Thread (Amazon Bedrock), an endpoint in the Claude API's beta Managed Agents interface, at `GET /anthropic/v1/sessions/{session_id}/threads/{thread_id}`. What comes back is a `BetaManagedAgentsBedrockSessionThread` object. It represents an execution thread within a `session` on Amazon Bedrock. Since each session has one primary thread plus zero or more child threads, the object describes one of those threads and not the session as a whole. In Anthropic's example response, the object's `type` is `"session_thread"`. Mei-Ling renames the variable and writes `BetaManagedAgentsBedrockSessionThread` in the wrapper's comments.